**What kinds of output can I get from the vendor agreement review in Anthropic's commercial-legal plugin?**

The `vendor-agreement-review` skill, part of the commercial-legal plugin in Anthropic's claude-for-legal repository, offers three formats. The full review memo is the default, so it is what you receive if you specify nothing. A Slack-sized summary of two lines and a link covers the case where someone asks "is this okay?" in a channel. The third format is a redline document, meaning a marked-up .docx with tracked changes, and the skill produces it only if the user asks for it.